**Does the Word file have images? Check before converting**

One question decides how to prepare a Word document for the Claude Messages API. If the file includes images, such as screenshots in a training handout, export it to PDF so that Claude's PDF support can parse those images and citations can come from the PDF. If it is text only, extract the plain text and include it in the message itself, which is also the approach for Excel workbooks. Conversion is needed because the `document` block accepts neither .docx nor .xlsx.